Configuration notices appear in the gap output of Anthropic's Regulatory Counsel plugin under one condition only: a needed value is blank or has been left as `[PLACEHOLDER]`. When the values are filled in, Claude is instructed to leave the subject unmentioned. The settings in question are who owns the response to gaps and how gaps escalate, both stored in `~/.claude/plugins/config/claude-for-legal/regulatory-legal/CLAUDE.md`. The skill that reads them and sets this rule is the regulatory-legal gap-surfacer.